**If Claude deletes a collection through the Flipsnack connector, it's gone for good, isn't it?**

It isn't. Deleting a flipbook collection through the Flipsnack connector for Claude moves it to the Flipsnack trash, and a collection in the trash can be restored from there. A confirmation step also comes before the move: deletion is marked as destructive, so the connector's listing in the Claude marketplace says Claude asks before running it. The connector's tool list includes `collection_delete`. Updating a collection and replacing its reader permissions carry the same destructive marking.